A photo-archiving agent uses a client that signs each request with AWS SigV4. After the developer moves the secret into a Claude Managed Agents vault (beta) as an `environment_variable` credential, every signature comes out invalid.

The reason is where substitution happens. The real secret is inserted at egress, as the request leaves, and never inside the sandbox. Code running locally reads only an opaque placeholder, so a client computing a signature from the secret signs with the wrong value. Likewise, a client that checks the credential's format at startup might refuse the placeholder.

This credential type suits clients that send the secret verbatim in an outbound request, in a location enabled by `injection_location` (its `header` or `body` boolean). Before storing other keys this way, the developer checks whether each client transmits the value as is or processes it locally.